Tomás looks after the login code of a large web application. His current sign-off rules depend only on which folder a change touches, and sensitive edits sometimes show up in unexpected places. He also doesn't want the person who wrote a sensitive change to be counted among those who approve it.

Policies for Claude Approvals, the beta approval agent in Anthropic's Claude Ship, are files in the repo, and they give him four controls:

- They can go beyond file paths by using classifiers that the team defines.
- They set how many people each change needs.
- They can require a person on sensitive code.
- They let the team choose whether the author counts.

Tomás can define a classifier for the changes he worries about, require a person for them, and choose that the author doesn't count.